**Q: My Cowork scheduled tasks were being moved to the cloud automatically, but if I opened my laptop before Wi-Fi connected, nothing happened for hours. Did that ever get sorted out?**

Yes, Claude Desktop v1.52386.3 (2026-09-11) changed the timing. Before that release, the app tried the automatic move of Cowork scheduled tasks at once, and after a failed try it waited hours. With v1.52386.3, the app began waiting about a minute after the computer wakes, and checking again each minute while the computer is offline. The change applied only to accounts where the automatic move of scheduled tasks to the cloud had already started.